Before submitting a fellowship application, a plant geneticist wants to know whether her argument for the project's importance is solid enough. The Optimization Function Selection skill in Anthropic's bio-research plugin gives six indicators that a project is in good shape. It has a clear statement of its optimization function, meaning the metrics by which it should be evaluated. It earns a MEDIUM-HIGH score on at least one axis of that two-axis framework. The framework matches the project type. The scientist is aligned with key stakeholders. The communication signals the framework clearly. The work has been benchmarked against comparable work. She can read her draft against these six items, checking for example that she has named comparable projects and that her advisor agrees on the framework.